**Does a message between two terminals on one computer go through Anthropic's servers?**

It does not. If Claude in one Claude Code session writes to another Claude Code session on the same machine, the text is never routed via Anthropic servers. The channel depends on the operating system: native Windows uses a named pipe that belongs to the individual session, while macOS and Linux use a socket that belongs to the individual session. This is the same-machine route of cross-session messaging. Messages to sessions on your other machines or in the cloud take a different route, through Anthropic servers.